**`metadata.anthropic_cookbook` in claude-quickstarts**

`metadata.anthropic_cookbook` is a tag that the CLAUDE.md guide of the anthropics/claude-quickstarts repository requires on every Managed Agent that a quickstart creates. Its value is `claude-quickstarts/<quickstart-directory>`, so the quickstart in the `chat-sdk` directory uses:

```
claude-quickstarts/chat-sdk
```

The tag can be set in `agent.yaml`, in `ant apply` frontmatter, or in the `agents.create` call. According to the guide, it is how the repository's maintainers see which quickstarts people run.